**`kubectl delete sandboxes` for a deleted session's volume**

In self-hosted Claude Managed Agents on GKE, this command deletes the Kubernetes object that owns a session's volume. The files go with it unless the storage class's reclaim policy is `Retain`:

```bash
kubectl -n cma delete sandboxes -l anthropic.com/session-id=<session-id>
```

Other clusters use `sandboxclaims` instead of `sandboxes`. Run it only after confirming that the session is deleted. With the server's port forwarded and `ANTHROPIC_API_KEY` set, retrieve the session with the `ant` CLI:

```bash
ant --base-url http://127.0.0.1:8400 beta:sessions retrieve --session-id <session-id>
```

Proceed only on `404 Not Found` with `Session not found`. If a session prints, stop.